Billing for Claude Fable 5.1 starts from two base rates, quoted per MTok (million tokens): $10 for input and $50 for output. An output token thus costs five times as much as an input token. Requests sent through the Batch API are discounted by 50% on input and on output alike, which works out to $5 and $25 per MTok on Claude Fable 5.1.